An identity administrator named Hannah gets a ticket: a client connects to the company's HTTP-based Model Context Protocol (MCP) server but refuses to begin the login. She runs the login service and needs to know what clients read from it.

The relevant standard is RFC 8414, Authorization Server Metadata, which MCP authorization builds on. The authorization server is the party that authenticates users and issues tokens. After a client learns which one to use, it fetches that server's metadata and receives its endpoints and capabilities.

Hannah should open the metadata and check two fields. It should contain `code_challenge_methods_supported`, because some clients work without it and others refuse to connect. Its `issuer` should match the Protected Resource Metadata document that the MCP server publishes. OpenID Connect Discovery 1.0 is the alternative to RFC 8414 for this metadata.